At a solar-panel installer, the HR system already fires an event whenever an employee is promoted or leaves. The engineer who maintains the quoting assistant wants those events to change who can do what in the company's Anthropic organization, because today someone edits it by hand from an email.

The member calls of the Claude Platform Admin API cover both events. In the Python SDK (releases from August 26, 2026 on), they sit under `client.beta.organization.users`:

```python
# Promotion: give the member a different role
client.beta.organization.users.update("user_...", role="developer")

# Departure: take the member out of the organization
client.beta.organization.users.remove("user_...")
```

Each takes the member's user ID as its first argument. `update` leaves the person in the organization with the new role, while `remove` ends the membership. The handler can look up IDs by iterating `client.beta.organization.users.list(limit=10)`, whose items carry `id`, `email` and `role`. An Admin API key in `ANTHROPIC_API_KEY` authenticates the default client.